**Q: Will any MCP server work behind a Claude Enterprise MCP tunnel? I have a handful written by different teams and haven't looked at how each one is built.**

No, so audit them before you deploy the tunnel stack. Every MCP server reached through the tunnel has to meet three conditions:

1. It uses the Streamable HTTP transport.
2. It requires OAuth.
3. It fits the limits for MCP servers that apply to tunnels.

Ask each team which transport their server uses and whether it requires OAuth. A server on a different transport, or one that accepts callers without OAuth, doesn't meet the prerequisites and needs changes before you add it as a connector.